Graphify is a plugin listed in the Claude Marketplace. It connects Claude to a user's Graphify workspace, and once that connection exists, the user can work with a codebase from inside Claude in four ways: exploring the codebase's structure, tracing its dependencies, assessing the impact of a change, and recalling repository knowledge held in Graphify.